**Combining valuation methods into one price target**

Weights of 50% for discounted cash flow, 40% for comparable companies and 10% for precedent deals serve as an example, in Anthropic's initiating-coverage skill, of how several methods combine into a final price target. The report must give the weighting rationale, the weighted average calculation and a valuation range of low, base and high. The skill's Task 5 reference in the anthropics/financial-services repository names this part Valuation Reconciliation. A separate part addresses the relevance of past deals, analyzes the control premium and states a per-share value. It appears only if applicable and is titled Precedent Transactions.